**Code review: parsing a refund decision out of Claude's prose (Python)**

The change under review asks Claude, through the Claude API, to judge a refund request in free text. It then pulls the verdict out of the reply:

```python
import re

def extract_decision(reply_text):
    match = re.search(r"decision:\s*(approve|deny)", reply_text, re.IGNORECASE)
    return match.group(1).lower() if match else None
```

**Comment 1: the regex is the warning sign.** Whenever we write a pattern to dig a decision out of model output, that decision ought to have been a tool call. We are recovering structured intent from free-form text, which tells us the structure belongs in a tool schema, the definition of a tool's inputs that we supply with the request.

**Comment 2: we want an object, and a schema gives us one.** The caller needs JSON with particular fields, such as the verdict and the order it applies to. Prose that merely happens to mention those values is a weaker substitute. A tool schema enforces the shape, and the arguments arrive as a JSON object in a `tool_use` block.

**Comment 3: the follow-up step is an action anyway.** After the verdict, we update the order record. Claude can say that the record should change, but only a tool can carry out that side effect.

**Comment 4: which kind of tool.** Refund rules are our own business logic behind an internal API, so this calls for a user-defined client tool. That makes our service responsible for running the call, returning a `tool_result` block and driving the agentic loop while `stop_reason` is `"tool_use"`.

Requested change: remove `extract_decision` and define the decision as a tool.